**The `live_value` lookup in commerce-agents**

`live_value` is a lookup that a backend passes to the ledger at apply time in Anthropic's commerce-agents merchant agent, where every merchant write is staged until a person approves it. The lookup returns an item's current value. With it, a change that was staged against a value that has since moved is refused at apply, and the refusal carries a note to re-stage the change from the current value.